**Is "no budget" a state I can toggle a Claude Managed Agents session in and out of, like a feature flag?**

It only toggles in one direction. In Managed Agents (beta), a session budget is a hard spend ceiling, and once you remove it with `"budget": null`, that session can never be given another one. Budgets are attached at creation, and adding one to an existing session that has none is rejected with a 400 error.

If you want more headroom with a limit still in force, update `max_list_cost` to a larger value instead:

```json
{
  "budget": {
    "type": "limit",
    "max_list_cost": { "amount": "1500", "currency": "USD" }
  }
}
```

The amount is in cents, so `"1500"` is $15. It must exceed the list cost that the session has already consumed.